**Configuration error when constructing a desktop driver**

If creating your driver for the Claude SDK computer toolset (in beta for Python and TypeScript) raises a configuration error, check whether it has keyboard tools and no approval function. Implementing any of `type`, `key` and `hold_key` triggers the requirement. You can resolve it by disabling those tools through `configs`, or by supplying a callable that approves or refuses each call, which the constructor takes as `confirm`. Here `MyDesktop` is your driver class, `display` your desktop handle and `ask_user` your own function.

```python
from anthropic.tools.computer import BetaComputerConfirmContext

def confirm(context: BetaComputerConfirmContext) -> bool:
    return ask_user(f'Allow the "{context.member}" tool?')

desktop = MyDesktop(display, confirm=confirm)
```